The error code reference in the Zoom plugin's "SDK Logs & Troubleshooting" file lists five codes that apply on all platforms. Code 0 is success and not an error, 1 is a generic error, 2 is an invalid argument, 3 is an invalid token and 4 is a timeout. The file's troubleshooting table also has a row for "Error code 0", advising a check of the SDK docs since 0 often means success. The plugin is in Anthropic's knowledge-work-plugins repository.